Display size, a tool name and a beta header were all part of a computer use request on a model such as Claude Opus 5. This Python SDK call shows that older form on the Claude API:

```python
client.beta.messages.create(
    model="claude-opus-5",
    max_tokens=4096,
    betas=["computer-use-2025-11-24"],
    tools=[
        {
            "type": "computer_20251124",
            "name": "computer",
            "display_width_px": 1024,
            "display_height_px": 768,
        }
    ],
    messages=[{"role": "user", "content": "Open the display settings."}],
)
```

For Claude Opus 5.6, all three go away. Call `client.messages.create` with `model="claude-opus-5-6"`, leave out `betas`, and reduce the tool list to a single field: `tools=[{"type": "computer_toolset_20260801"}]`.